**How to turn on OneNote in the Microsoft 365 connector for Claude Desktop on third-party (3P)**

These steps are for admins at organizations that run Claude Desktop on third-party (3P). In that setup, Claude Desktop does its model inference through a provider that the organization itself configures. OneNote support in the app's built-in Microsoft 365 connector was announced in the Claude changelog on Dec 10, 2026, together with support for sharing links and for SharePoint lists and HTML pages.

The control involved is the connector's scope setting. Scope is where an admin chooses which of the new additions the organization's users can use, and OneNote comes with new permissions of its own that have to be added there.

1. **Check the desktop app version across the organization.** Every computer needs version 19.9903.0 of the Claude desktop app. The condition covers all computers, so a partial rollout does not satisfy it.
2. **Leave the OneNote permissions out until that check passes.** The order matters: the version requirement comes first and the scope change comes second.
3. **Add OneNote's new permissions to scope.** This is the step that turns OneNote on.

While working in scope, an admin also decides about the other additions from the same update: SharePoint lists and HTML pages, sharing links, and coworker contact details in people search. Users get whichever of these the admin selects. Anthropic's docs have further details on the setup.